`approved(input.To)` is the application's own check in this denial pattern for the Claude API Go SDK's beta tool runner (`BetaToolRunner`). It sits at the top of the tool's handler, before any work. When it returns false, the handler exits with two values: an empty `anthropic.BetaToolResultBlockParamContentUnion{}` and an error, built with `fmt.Errorf`, that explains the denial and names the recipient.

```go
if !approved(input.To) {
    return anthropic.BetaToolResultBlockParamContentUnion{}, fmt.Errorf("denied by the user: %s", input.To)
}
```